An engineer building a genealogy-record transcriber tightened one rule in his grader, a file named in `_state.json.harness_paths`, and the next scoring run quit at once with status 2. He suspects a crash.

Nothing crashed. In `/claude-api hillclimb`, where Claude repeatedly edits an app and re-runs a fixed eval, the scaffold's runner hashes its harness: itself, any lockfile beside it or in the directory it is run from, and the listed files. Exit code 2 reports that this hash differs from the one last recorded with `--approve-harness`. The run remains blocked until the user has seen the diff and said OK. So the engineer reviews the grader change and, if he accepts it, runs the runner with `--approve-harness` himself. That flag is the user's to run, and an unattended round must never pass it.